**Ask permissions in Claude Code**

Ask permissions are a feature added in version 1.0.72 of Claude Code, Anthropic's agentic coding tool for the terminal. They let a user have Claude Code always ask for confirmation before it uses specific tools. The user picks those tools through the `/permissions` command.

```
/permissions
```